A car wash chain texts customers after each visit and wants Claude to mark every reply as positive, negative or neutral. The developer reasons that a one-word answer needs only a handful of output tokens and sizes the cap to match.

That estimate misses part of the count. Claude Haiku 5.5 (`claude-haiku-5-5`) thinks by default, and its thinking tokens count toward `max_tokens` along with the visible answer. Anthropic's Python example for the Message Batches API, which processes Messages API requests asynchronously, handles a one-word sentiment label by setting `max_tokens=1024` together with `output_config={"effort": "low"}`:

```python
from anthropic.types.message_create_params import MessageCreateParamsNonStreaming

reply = "Missed the back bumper again."
params = MessageCreateParamsNonStreaming(
    model="claude-haiku-5-5",
    max_tokens=1024,
    output_config={"effort": "low"},
    messages=[{
        "role": "user",
        "content": f"Classify as positive/negative/neutral (one word): {reply}"
    }]
)
```

The car wash developer uses the same pairing, so the limit covers the thinking as well as the label.